Two days into a veterinary clinic's booking assistant, a developer is still writing plumbing. The clinic's calendar vendor hosts its tools on a Model Context Protocol (MCP) server, and she has been building her own client program to sit between that server and Claude.

She can drop that program. The MCP connector, a beta feature of Claude Platform, connects to remote MCP servers directly from the Messages API, so no separate MCP client has to be implemented. Her request describes the calendar server in the `mcp_servers` array and adds a matching `mcp_toolset` entry to the `tools` array. A supported model such as `claude-opus-5-6` can then use the server's tools.

Two limits apply. Only tool calls from the MCP specification are currently supported, and the server must be publicly exposed through HTTP.